**Q: My Claude agent renders videos with FFmpeg. Once the file exists, isn't the job done?**

Producing the file is only one of the agent's jobs. A video creation agent built on Claude needs to do three things: generate the video content with tools like FFmpeg, verify that the audio dialogue is placed correctly, and check that the visual elements appear as expected. The last two are environment inspection, where Claude observes what its actions actually produced. They matter because Claude operates blindly and needs a way to see its results. Plan for both checks in the design, and use the system prompt to tell Claude how to carry them out before it treats the video as finished.